**Q: How granular should perf logging be when evaluating a tool-using Claude agent? One total per run?**

Go finer than that. A total per episode (one complete run of a task) blends everything the agent did into a single figure, and in that figure a slow tool is indistinguishable from a slow model. Record tokens, cost and timing for each model call and for each tool call. Say an episode takes far longer under one variant: the per-call breakdown shows whether the time went to Claude's requests or to a database lookup tool. With only the episode total, you can't tell which of the two to blame.